Writing the onboarding guide for a school-bus routing tool, a developer has to list what exists after Claude is connected to the company's Google Cloud project. A teammate's draft says both "expect an Anthropic organization" and "turn on Google's API," and it is unclear whether both lines apply.

Each line describes a different offering. Claude Models on Google Cloud (Anthropic managed), where Anthropic operates the Claude API, comes with a new Anthropic organization for the project. Its account setup steps cover which services to enable.

Claude Models on Google Cloud (Google managed), where Google operates Claude models as part of Agent Platform, involves no Anthropic organization. The service to enable on the project is the Agent Platform API, `aiplatform.googleapis.com`.

If the routing tool uses the Google managed offering, the guide lists `aiplatform.googleapis.com` and drops the organization line.